**Point and counterpoint: should our credential template leave everything open?**

Two engineers wrote short positions on a template for `environment_variable` credentials in Claude Managed Agents (beta). These vault credentials replace an opaque placeholder with the real secret as a request exits the agent's sandbox.

**For an open template.** Use one broad API key, `"type": "unrestricted"` networking and substitution in every part of the request. Fewer integrations will fail on a setting that someone forgot.

**For a narrow template.** The credential has separate controls, and each limits something different.

The first is `allowed_hosts` inside `networking`, which names the hosts for which the secret is substituted. The agent also needs the domain allowed at the environment level to reach it.

The second is `injection_location`, an optional sibling of `networking` inside `auth`, spelled `injectionLocation` in Java and PHP and `InjectionLocation` in C# and Go. Its booleans `header` and `body` (`Header` and `Body` in C# and Go) pick the parts of the request. Creating with `{"header": true}` leaves `body` at `false`. Most services take their key from a header anyway, and bodies are the wider exposure surface because they are often assembled from content the agent is working with.

The third is the key itself. The agent can perform any action the key authorizes, so extra permissions increase the harm that unexpected behavior could cause.

A too-narrow setting is also recognizable. When a service receives the literal placeholder, either its host is outside `allowed_hosts` or the location is disabled, since placeholders in a disabled location are neither substituted nor stripped.

**Outcome.** The template lists hosts explicitly, starts header-only and uses keys limited to the agent's needs. Body injection is enabled per credential for clients that send the secret there.